The Claude Tag spend limit caps how much of an organization's usage balance Claude Tag can use each month. Claude Tag is Claude working in a team's Slack channels, on Team and Enterprise plans, and channel work draws from that balance instead of from individual seats. After launch, the limit is changed at `claude.ai/admin-settings/usage/claude-tag`. One-to-one direct messages from members who have connected a Claude account run on the member's own claude.ai account and aren't capped by it.